**`main.log` says "must be same-origin" on Claude Desktop sign-in**

*Q: We put our own agency alias in `bootstrapUrl`, since I assumed any name leading to Claude for Government would work. Clicking **Sign in with your organization** fails instantly, and `main.log` says an address "must be same-origin" as the configured host. Ideas?*

A: The alias is the cause. This failure appears when `bootstrapUrl`, the setting that tells Claude Desktop where to reach Claude for Government, points at an alias your agency operates instead of the host provided to your agency. The sign-in screen can also say **This server isn't set up for sign-in**. Put the provided host in `bootstrapUrl` exactly as you received it, redeploy the profile, then fully quit and reopen Claude Desktop.